Grouping a Claude Code plugin's agents by the role they play is shown with two folders in a sample from Anthropic's anthropics/claude-plugins-official repository. Agents for orchestration, such as deployment-orchestrator.md and rollback-manager.md, go in one, and specialized agents, such as kubernetes-expert.md, terraform-expert.md and security-auditor.md, go in the other. The sample is enterprise-devops, from the advanced example of plugin-dev's plugin-structure skill, and its `plugin.json` declares the folders this way:

```json
"agents": ["./agents/orchestration", "./agents/specialized"]
```